**Q: Finance asked for a script that reports what we spend on Claude. A coworker says cost reporting from code is only for teams building on the API, and we mostly use claude.ai through Claude Enterprise. Are we out of luck?**

Your coworker is mistaken. The Usage and Cost Analytics API reports token usage and cost for either kind of Claude organization: a Claude Console organization, which is for building with the Claude API, and a Claude Enterprise organization, which is for using Claude apps such as claude.ai.

Get an admin credential first. For Claude Enterprise, that can be an Enterprise Admin API key, which works through the APIs its scopes cover. Then call the Usage and Cost Analytics API for the token and cost figures.